# Walkthrough: a customer cancels a contract review halfway

An app built on Claude Managed Agents (beta) has a session reviewing contracts through a workflow run, a background program whose agents work in their own threads. The customer clicks Cancel. The app uses the Python SDK and wants to end the run and archive the session.

**Step 1.** The app sends `user.interrupt` without a `session_thread_id`. The agent's turn stops. The run does not, since an interrupt ends no run.

**Step 2.** The session goes `idle` with `requires_action`, because one thread's custom tool call, already allowed, still waits. A `user.message` would get a 400 in this state (a session with async tools can accept one), so the app cancels the call first:

```python
client.beta.sessions.events.send(
    session_id,
    events=[
        {
            "type": "user.custom_tool_result",
            "custom_tool_use_id": event.id,
            "is_error": True,
            "content": [{"type": "text", "text": "The customer cancelled the review."}],
        },
    ],
)
```

A call asking for confirmation would be cancelled by denying it instead.

**Step 3.** The app sends a `user.message` that asks the agent to stop its runs. Had the session been `idle` with `budget_reached`, this message too would return 400 until the budget was raised or removed.

**Step 4.** `workflow_run.status_ended` arrives with `result` `{"type": "stopped"}`.

**Step 5.** Once the session is `idle`, the app archives it.

Skipping step 3 and simply waiting is possible, but a paused run ends on its own only when its lifetime passes. Archiving early might fail with 400. It might also succeed, which ends each open run as `{"type": "stopped"}`, but then `workflow_run.status_ended` and any open phase's `workflow_run.phase_ended` never reach the stream and must be read by listing the session's events.